To learn which trends and behaviors matter in the use of its products, Anthropic needs a way to study usage that keeps individual privacy and customer confidentiality intact. It meets that need by analyzing data in aggregate with privacy-preserving methods, and the system built for this work is named Clio. The privacy promise covers Clio's research and aggregate usage runs; Anthropic's separate version of Clio for improving safety systems yields results linkable to individual accounts, under strict access controls.